**Q: I set `max_items = 0` on `anthropic_beta_bedrock_agents` to make it fetch nothing for now. That works, doesn't it?**

It does the opposite. On the `anthropic_beta_bedrock_agents` data source of the Anthropic Terraform provider (public beta), `max_items` is an optional number that sets the maximum number of items to fetch, and a value of 0 is treated the same as leaving it unset: all items are fetched.

To limit the results, give `max_items` a number above zero. This block fetches at most ten agents into the read-only `items` list:

```hcl
data "anthropic_beta_bedrock_agents" "limited" {
  max_items = 10
}
```

Remove the argument, or set it back to 0, when you want the full list again.